A genealogy app lets Claude hunt for an ancestor's ship manifest by searching, fetching archive pages and searching again, all within one request. Its developer already caches the tool list and wonders how to get those intermediate results cached too.

The Claude API does this without extra code. Web search, web fetch and code execution are examples of server tools. When a request has prompt caching enabled, meaning it contains at least one `cache_control` marker, the API places its own cache breakpoint on a server tool's result before the next iteration of the agentic loop runs. The developer only has to keep a marker in the request, for example on the last tool definition:

```json
"cache_control": { "type": "ephemeral" }
```

The breakpoint that the API adds always uses the default 5-minute TTL (cache lifetime), even if the app's own markers are set to 1 hour.